`thinking.block_binding` depends on the `thinking-binding-controls-2026-08-01` beta header in the Claude API. A request that includes the field but lacks the header is rejected with a 400 `invalid_request_error`, and the message ends in:

```text
block_binding: Extra inputs are not permitted
```

The fixes are to add the header, turn thinking on, or remove the field from the request.